`CLAUDE_CODE_NO_FLICKER=1` is an environment variable that enables Claude Code's fullscreen rendering, a research preview. It overrides the crash fallback: normally a failed start, meaning a fullscreen session that crashed before starting successfully, sends the next session to the classic renderer, but a session with this variable set renders fullscreen anyway. Claude Code also leaves that session out of its count of failed starts.

```bash
CLAUDE_CODE_NO_FLICKER=1 claude
```